The `/process-doc` command in Anthropic's Operations plugin (repository anthropics/knowledge-work-plugins) accepts input in three forms. The user can describe the business process, paste existing docs about it, or give only the name of the process. When only a name is given, the skill has Claude ask the right questions. The skill then tells Claude to produce a complete standard operating procedure (SOP).